**Historical context without clutter in an Agent Skill**

Where should a retired endpoint go when the Skill's main instructions ought to describe only today's approach? For Agent Skills, the instruction files Claude reads on Claude Platform, the recommended layout splits the material in two. What Claude should do now sits under a "Current method" heading. What used to apply moves lower down, for instance into a `<details>` block whose summary reads "Legacy v1 API (deprecated 2025-08)", with a note that the endpoint is no longer supported. History is preserved and the main content stays clean. That lower area is the "Old patterns" section.